**`restart: true`: three actions and what is lost**

`restart: true` in a call to the Claude API bash tool (`bash_20250124`) means the application should replace its shell session. The input looks like this:

```json
{"restart": true}
```

The application kills the shell process, starts a new one, and returns a `tool_result` that confirms the restart. The new session begins clean. The working directory, the environment variables and any running processes from the old session are gone.